**I ran `mcp dev` on my Python MCP server. Where does the inspector actually show up?**

I'm following the Claude Academy course "Building with the Claude API" and expected a window to pop up. Which port is it on, and how do I get to the dashboard?

**Answer:** The MCP Inspector is a web page. As that course describes it, this command starts a development server on port 6277 and gives you a local URL:

```bash
mcp dev mcp_server.py
```

Open the URL in your browser and the MCP Inspector dashboard loads. One caveat applies: the course's pictures and video show version 1 of the inspector, while `mcp dev` in the Python MCP SDK now starts version 2, which needs Node.js 22.19 or later. Your interface will differ in places from the screenshots.